One OpenID Connect (OIDC) app registered in the Identity Provider, one file named `gateway.yaml` pointed at both the OIDC issuer and the upstream credential, and a downloaded copy of the Claude Code CLI binary make up the server-side setup for Anthropic's self-hosted control plane for Claude Code. These are the deployment instructions Anthropic gives for the Claude apps gateway.